**My project sits under an automounted path, and Claude Code seems to stall on the automounter while searching parent folders. Can I make it skip those?**

Claude Code looks in the folders above your working directory for files such as `CLAUDE.md`, skills and `.mcp.json`. When those lookups wait on your automounter, list the automount root folders in `CLAUDE_CODE_AUTOMOUNT_ROOTS` and Claude Code skips them. You need v2.1.323 or later.

Each entry has to be an absolute path that contains no symlink. Separate multiple paths with `:` on Unix or `;` on Windows. With two example roots on Unix:

```bash
export CLAUDE_CODE_AUTOMOUNT_ROOTS="/net:/auto"
claude
```